**Our voice assistant can't afford slower replies, so we run Claude Opus 4.8 at `low` effort. Some requests need several reasoning steps, though. Any way to help without changing the level?**

Yes, add targeted guidance to the prompt. Effort is the setting that trades intelligence for speed and cost, and at `low` Claude Opus 4.8 has some risk of under-thinking moderately complex tasks. Raising effort to `high` or `xhigh` is the usual remedy, but when latency keeps you at `low`, tell the model that the task needs careful work:

```text
This task involves multistep reasoning. Think carefully through the problem before responding.
```